**`AutoPagerAsync` usage since Anthropic Java SDK 2.0.0**

`AutoPagerAsync` handles asynchronous auto-pagination in the Anthropic Java SDK, and its usage changed in version 2.0.0 (2025-05-22). The returned object offers three calls. `.subscribe(...)` registers a callback that runs for each page item, `onCompleteFuture()` returns a future that completes once all items have been processed, and `.close()` ends auto-pagination early.

```java
// pager is the returned AutoPagerAsync object
pager.subscribe(item -> System.out.println(item));
var allProcessed = pager.onCompleteFuture();
```